Two lifetimes matter when an Idira Secure Workload Access (SWA) workload calls the Claude API through Workload Identity Federation. The JWT-SVID, the identity token that SWA issues, follows the trust domain's `jwt.token_ttl`. The Anthropic access token received in exchange is limited on Anthropic's side, in the federation rule. To bound how long that access token lasts, set the rule's `token_lifetime_seconds` field, keeping in mind that other factors can limit the lifetime too.